Choosing a model for an agent that stores notes between conversations means choosing one that supports Claude's memory tool, `memory_20250818`. Support spanned three model lines: Opus with `claude-opus-4-1` (Claude Opus 4.1) and `claude-opus-4` (Claude Opus 4), Sonnet with `claude-sonnet-4-6` (Claude Sonnet 4.6) and `claude-sonnet-4` (Claude Sonnet 4), and Haiku with `claude-haiku-4-5` (Claude Haiku 4.5). These five were the models named in the Claude Cookbook memory notebook written for Claude Sonnet 4.6 and published on May 22, 2025.